An engineer who reviews, deploys and hosts an API wrapper starts from prepared material: an assessment of the API, a scoped surface design, generated code, a field mapping and instructions for deployment. A customer's database administrator who creates a view and grants read access likewise gets an access request, with the view definition or SQL and a field mapping already written. The preparation in both cases is done by the custom-connector skill in Anthropic's Claude for Manufacturing plugin, at Tier 3 (API wrapper) and Tier 4 (database view) of its access ladder.